A developer is building a video-editing assistant in TypeScript. Its export tool needs several minutes, and the chat freezes until each export ends. Async tools on the Claude Messages API fit this case: the application answers the slow call immediately with a `tool_result` marked as running, Claude keeps working, and the real result follows later. Claude also needs the wait tool, which it calls when it has nothing left to do or say until a result arrives.

In the TypeScript SDK, the client and the wait tool look like this:

```typescript
const client = new Anthropic({ maxRetries: 10 });
const tools: Anthropic.ToolUnion[] = [
  { type: "wait_20261101", name: "wait", max_wait_seconds: 600 },
];
```

The export tool goes in the same array with its definition unchanged. The first answer to an export call is an `Anthropic.ToolResultBlockParam` with `status: "running"`. Ten retries keep a short API overload from ending the loop in the middle of an export.